**I've already grouped artifact activity by product, RBAC group and user in the Claude API's beta organization analytics. Connector activity offers those same three dimensions, doesn't it?**

It does. `BetaAnalyticsConnectorGroupBy`, in the beta organization Analytics API, is the dimension to group connector activity by, and it is defined as:

```
BetaAnalyticsConnectorGroupBy = "product" or "rbac_group_id" or "user_id"
```

Those are the same three values that `BetaAnalyticsArtifactGroupBy` allows for artifact activity: `"product"`, `"rbac_group_id"` and `"user_id"`. The two remain separately named types, one for connectors and one for artifacts, but their lists of dimensions match.